An administrator at an architecture studio has created a Desktop-app OAuth client so that staff can use Sign in with Google in Claude Desktop on 3P. Google also issued a secret for the client, and she assumes that she'll have to type it into each machine by hand because anything called a secret surely can't be set centrally.

The secret belongs in `inferenceVertexOAuthClientSecret`, labeled "Google OAuth client secret" in the app. It is a string key in the Vertex group, available since version 1.2581.0, and it pairs with the client named in `inferenceVertexOAuthClientId`. Google does not treat the secrets of such clients as confidential, so the Admin Console can set this key.

```json
{
  "inferenceVertexOAuthClientId": "<Desktop-app OAuth client ID>",
  "inferenceVertexOAuthClientSecret": "<secret for that client>"
}
```